Minutes after hearing that his company may keep data in its own bucket, a developer of a warehouse training chatbot resends his request and still sees `grant_required`. He starts drafting a complaint.

A retry comes first. The code is returned by Claude Admin API requests for External Storage, the bucket used for customer-owned storage with Enterprise Frontier Safeguards (EFS, in beta), when Anthropic's approval doesn't cover the request. A new approval can need a short while to reach the API, so a request sent immediately afterward can still be refused. He sends it again, and contacts his Anthropic account team if the error keeps returning.

For a team without approval yet, the order is this: check that an Organization Admin has accepted the EFS and Enterprise Data Controls terms, ask the Anthropic account team for approval, and then resend the request.